**Curious about internals: once the Claude API has processed a strict tool's schema, is it stored with my conversation or somewhere else?**

Somewhere else, and only for a limited time. For a tool defined with `strict: true`, the Claude API compiles the `input_schema` into a grammar and caches the compiled schema separately from message content (prompts and responses). The caching is temporary: a tool schema is kept for up to 24 hours, counted from the last time it was used. The separation matters for HIPAA. Cached schemas do not receive the same protections for protected health information (PHI) as prompts and responses, so PHI must not be placed in tool schema definitions.